Amara, a staff engineer, wants to stop idling through builds and run several Claude Code instances at once. She asks what has to be in place first.

Anthropic's AI-native SDLC playbook lists the requirements for parallel sessions, each a full Claude Code instance on its own task. She needs a CLAUDE.md, because every session reads that context file. She needs a git repository, since worktrees (separate checkouts on their own branches) provide the isolation. Permission settings should be tuned so sessions aren't stuck on approval prompts for commands her organization considers safe. The feedback loop from the playbook's Stage 4: Test also helps, because a session that can verify its own work needs less supervision.

Her role changes as well. The playbook says the engineer's job moves to orchestrating and, eventually, to building and monitoring loops.